Three missing inputs weaken a bid/no-bid recommendation on a request for quote, and each must be disclosed. Absent quote history leaves no precedent, which is stated outright instead of being taken to mean the part is new. Absent ERP closed-work-order cost removes any actual-cost comparable, so scoring rests on capability and dates alone and admits it. An absent capability profile means manufacturability went unchecked, so the recommendation declares itself constraint-free. These degradations are set out in `customer-inquiry-intake`, a skill in Anthropic's Claude for Manufacturing plugin.